`.significant` is the flag the hillclimb renderer checks before heat-tinting a cell in the eval report. It is a boolean on `PairedDelta`, true when the confidence interval over per-case deltas excludes zero. These objects sit in `paired`, an optional field of a `Variant` (one compared version) in the hillclimb/v2 `state.json`:

```ts
paired?: { [split]: { [metric_id]: PairedDelta } }
```

A delta versus baseline that is within noise leaves the cell neutral, and the numbers remain in `paired` for audit.